"Where do I upload the new certificate?" asks Mei, who looks after logins for two sister companies. She updated one company's Claude connection easily, but she has no certificate at all for the second and assumes that something is missing.

Single sign-on (SSO) credentials in Claude (Team and Enterprise plans) and Claude Console depend on the connection type. Both updates begin with "Manage SSO" in the **Authentication** section.

For a SAML connection, Mei finds the **Metadata configuration** section, clicks "Edit," and updates the certificate information. For an OpenID Connect connection, she replaces the expired client secret with the new one from the Identity Provider, the company's login service. OpenID Connect connections don't use a certificate, which explains the gap if the second company connects that way.

In either case she saves her changes and clicks "Test sign-in" to confirm the result.